**Anthropic Java SDK 0.1.0-alpha.9**

Version 0.1.0-alpha.9 of the Anthropic Java SDK was released on 2025-01-22 with two client features. The first made message roundtripping more robust. The second added support for the results endpoint. This alpha came after 0.1.0-alpha.7 (2025-01-14) and before 0.1.0-alpha.10 (2025-01-29), in the weeks leading up to the 0.1.0 release of 2025-01-31.